A team lead at a publishing house invited two freelancers to the company's Claude organization in spring, then found she couldn't invite a third. Operations manager Kwame wants a timeline of when that ability was switched off or on.

The Claude Compliance API activity feed uses two separate types for this. `org_member_invites_disabled` records that an admin disabled member invites for the organization, and `org_member_invites_enabled` records that an admin enabled them. Kwame asks for both in one request:

```
GET /v1/compliance/activities?activity_types[]=org_member_invites_disabled&activity_types[]=org_member_invites_enabled
```

Neither activity has an `enabled` flag or any other field of its own. They carry only the common fields: `type`, `actor`, `id`, `created_at`, `organization_id` and `organization_uuid`. The direction of the change therefore comes from `type`. Sorting the records by `created_at` gives Kwame his timeline, and `actor` shows who acted each time.